The draft tool definition for a conference planning app has grown to nine input fields, covering helper counts, double-checking flags and permission switches. Its developer wonders where the rules for launching parallel agents really belong.

In Anthropic's orchestration mode example for the Claude API (Python SDK), the behavioral contract lives in the `Workflow` tool's `description`. That text opens with a purpose statement (split a large task into independent subtasks, run them as parallel agents, collect results) and continues with four labeled sections: Opt-in, Quality patterns, Granularity and Standing consent. The schema keeps a single required field:

```python
"input_schema": {
    "type": "object",
    "properties": {
        "subtasks": {
            "type": "array",
            "items": {"type": "string"},
            "description": "Independent subtask prompts to run as parallel agents",
        }
    },
    "required": ["subtasks"],
},
```

Standing consent depends on a mid-conversation system message confirming the mode, which only certain models and platforms support. Fanning out multiplies token usage.